An attorney at a state agency is setting up a litigation assistant and wants it to describe sign-offs the way her office handles them, which differs from a private firm. The `/cold-start-interview` skill of the litigation-legal plugin (anthropics/claude-for-legal) asks, "Which best describes where you're practicing?" and offers nine options:

1. Solo practitioner
2. Small firm (2–10)
3. Midsize firm
4. Large firm / Am Law
5. In-house (company legal department)
6. Government
7. Legal aid
8. Clinic
9. Other

She chooses Government. The answer refines the escalation and supervision language in her practice profile, the CLAUDE.md file that the interview writes. A user who chooses Other is asked for a one-sentence description, and the skill then has Claude pick the closest branch.